A research engineer at a biotech startup has an agent that reads eight long literature reviews, and its context swells until the run is in danger. She wants evidence of how much managed context can save.

The Claude API offers three first-party tools for this: tool-result clearing drops old, re-fetchable tool output, compaction replaces the conversation with a summary, and the memory tool stores notes externally. A Claude Cookbook demo published March 20, 2026 ran all three on an eight-document research agent. Context peaked at 169,938 tokens against 335,279 for the unmanaged baseline, and the session ended after 13 turns at 13,749 tokens. Its Python settings, with both edits enabled through betas, were:

```python
betas = ["context-management-2025-06-27", "compact-2026-01-12"]
context_management = {
    "edits": [
        {
            "type": "clear_tool_uses_20250919",
            "trigger": {"type": "input_tokens", "value": 200_000},
            "keep": {"type": "tool_uses", "value": 6},
            "clear_at_least": {"type": "input_tokens", "value": 30_000},
            "exclude_tools": ["memory"],
        },
        {
            "type": "compact_20260112",
            "trigger": {"type": "input_tokens", "value": 180_000},
        },
    ],
}
```

Those triggers were tuned for demo visibility and are not a production recommendation, so she should choose her own.